**Q: If I supply my own short story for an ELA lesson, the `k12-lesson-plan-creation` skill pastes it into the lesson files so students have it, right?**

It does not. The skill's ELA mapping (anthropics/k12-teacher-skills) tells Claude not to reproduce a text that is teacher-supplied or copyrighted. The lesson plan names such a text by title, author and where it lives, and it does so in two places: in Materials and in the phase that uses the text.

An anchor text, the central reading of the lesson, gets its own key under `shared` in `lesson.json` only if it is reproduced. The example key is `shared.passage`, with this shape:

```
{type: "source_card", title, author, excerpt}
```